**Q: Added credits ten minutes ago. Claude widget on my Android home screen still says "Usage limit reached." Broken?**

Probably not. That message appears on a custom Claude for Android widget that asks Claude for answers when you're past your plan's usage limit and have no usage credits to cover it. It can stay for 30 minutes or more after you add credits, so ten minutes is within the expected delay.

It's a different notice from "Daily limit reached," which shows after a widget has asked Claude 30 times in a day on that device. Custom home screen widgets are in beta on the Pro, Max, and Ultra plans.